Every morning, a backend engineer called Diego opens several fresh conversations in Claude Desktop's Code tab. Some should run on his Mac and others somewhere else, and he is tired of picking the location with the mouse each time.

The place where Claude Code runs is the session's environment, and it can be chosen from the keyboard. On the new session screen, **Cmd+Option+1** through **Cmd+Option+9** select an environment. When Diego needs one that doesn't exist yet, **Cmd+Option+0** opens the **New environment** dialog.

Both shortcuts belong to the new session screen in the Code tab's current layout, as opposed to the earlier layout. On Windows and Linux, Alt replaces Cmd+Option, giving Alt+1 through Alt+9 and Alt+0.